Proving that a Claude Managed Agents webhook request is authentic starts with its HMAC signature, which every delivery has. The correct approach is to leave the request headers exactly as received and pass them to `client.beta.webhooks.unwrap()` in the SDK's beta namespace. Code that hand-rolls a check on one header named `X-Webhook-Signature` targets a format Anthropic does not use here. The headers actually sent with each delivery are `webhook-id`, `webhook-timestamp` and `webhook-signature`.